**Bun and a local proxy: do I need an agent object?**

*Moving a script from Node to Bun. On Node I built an undici `ProxyAgent` for the Claude client. Same thing here?*

Bun's setup is shorter. With the Anthropic TypeScript SDK (`@anthropic-ai/sdk`), which supports Bun 1.0 or later, you give the proxy URL directly as a string. It goes in the `proxy` field of `fetchOptions`, the client option for custom `fetch` settings:

```typescript
import Anthropic from "@anthropic-ai/sdk";

const client = new Anthropic({
  fetchOptions: {
    proxy: "http://localhost:8888"
  }
});
```

Proxy options are specific to each runtime. The `ProxyAgent` passed as `dispatcher` is the Node.js configuration, so replace it with `proxy` when you port the script, and use your own proxy's address in place of `http://localhost:8888`.